**Don't declare a cloud provider's public range for a gateway**

Many tenants hold addresses in a cloud provider's public range, so treating that range as an internal network would let every one of them satisfy the same-block check that Claude Code's `/login` applies for a self-hosted Claude apps gateway. The check limits who can sign in, but it offers no proof of a machine's location. Only space under your organization's control should be listed in the managed setting `gatewayInternalNetworks`, supported in Claude Code v2.1.268 or later.